# Code review: moving an enrollment-link script to Google Cloud

A developer has a script that calls Create Action URL, an endpoint of the Claude API's beta user profiles API. The existing version targets the Claude API directly and matches the documented call:

```bash
curl https://api.anthropic.com/v1/user_profiles/$USER_PROFILE_ID/action_urls \
    -H 'Content-Type: application/json' \
    -H 'anthropic-version: 2026-10-21' \
    -H "Authorization: Bearer $ANTHROPIC_API_KEY" \
    -d '{"action": {"type": "enroll_end_user"}}'
```

The pull request ports it to Google Cloud (Anthropic managed) by replacing `api.anthropic.com` with `claude.googleapis.com` and touching nothing else.

**Comment on the URL.** Swapping the host is not enough. On Google Cloud (Anthropic managed), the familiar `/v1/user_profiles/.../action_urls` path follows a prefix that names the project: `/v1/projects/$ANTHROPIC_GOOGLE_CLOUD_PROJECT/locations/global/claudeOrganization/invoke`.

**Comment on authentication.** The bearer value differs between the platforms. At `api.anthropic.com` it is `$ANTHROPIC_API_KEY`. On Google Cloud it is the output of `gcloud auth application-default print-access-token`.

**Comment on what to leave alone.** The `anthropic-version: 2026-10-21` header carries over unchanged, and so does the body. The action `{"type": "enroll_end_user"}` is a `BetaUserProfileEnrollEndUserAction` object, meaning that the end user represented by the profile enrolls in a program.

**Suggested version:**

```bash
curl https://claude.googleapis.com/v1/projects/$ANTHROPIC_GOOGLE_CLOUD_PROJECT/locations/global/claudeOrganization/invoke/v1/user_profiles/$USER_PROFILE_ID/action_urls \
    -H 'Content-Type: application/json' \
    -H 'anthropic-version: 2026-10-21' \
    -H "Authorization: Bearer $(gcloud auth application-default print-access-token)" \
    -d '{"action": {"type": "enroll_end_user"}}'
```

Compared with the original, the revised script changes two lines: the URL and the `Authorization` header.